**Q: My project has several parts, and doing them one after another sounds slow. Does Anthropic's Claude Code, Level 2 workshop show a way to tackle them at the same time?**

It does, in a step called "Split the work." Participants run the pieces of their project in parallel with subagents, then bring the pieces back together. The pieces come from the earlier spec step, in which Claude Code turns the participant's goal into a spec split into pieces, each with acceptance criteria. Subagents are among the topics that Claude Code, Level 1 covers, and Level 2 expects you to be comfortable with them already, either from Level 1 or from your own use.